**What do I need in place before CI can push plugin builds? I was going to make a write-only key.**

Give the key both scopes. The Plugins API release-pipeline workflow uploads builds and also reads versions to check their scans, so the Enterprise Admin API key needs `read:plugins` and `write:plugins`.

The plugin has two requirements of its own. It must be owned by the organization, and it must be in a `manual` marketplace, since a marketplace synchronized from Git accepts no uploads. This request lists the organization's manual marketplaces:

```
GET /v1/organizations/plugin_marketplaces?owner_type=organization&source=manual
```

The API is limited to Claude Enterprise organizations. Claude Platform (Claude Console) organizations and organizations with HIPAA readiness enabled can't use it.